"Building agents: When to fold subagents into your main agent loop," published by Anthropic on October 22, 2026, argues that the understanding of how best to use models, and the guidance on best practice, evolve as the models themselves evolve. From this the article concludes that any one agent architecture is less important than the principle behind it, which it states as "measure, change one thing at a time, and keep what holds up."